The proxy set in `HTTPS_PROXY` is not on the path that Git traffic takes in self-hosted Claude Managed Agents. Your server connects straight to the Git host, which means your network must allow that connection. The server acts as a relay for the clones and pushes of a session's sandbox, the environment where the agent works on the cloned code. While relaying, it adds the repository's access token, so the token never enters the sandbox.